**Q: I'm new to PE. If I hand over a teaser, what is Claude supposed to pull out of it under Anthropic's deal-screening skill?**

Step 1 of the deal-screening skill in anthropics/financial-services tells Claude to extract nine items from the CIM (confidential information memorandum), teaser or description:

- Company: name, location and sector/subsector.
- Description: what the company does, in 1-2 sentences.
- Financials: revenue, EBITDA, margins and growth rate.
- Deal type: platform, add-on, recap, minority or carve-out.
- Asking price or valuation: the multiple, and enterprise value if stated.
- Seller motivation: why the owner is selling now.
- Management: whether it is rolling or exiting.
- Key customers: the concentration risk.
- Key risks: obvious red flags.

The fund's investment criteria are then applied to these facts in Step 2.